The `egressGateway` block in `cma-server-values.yaml` turns on the server's side of the `cma-egress` gateway for self-hosted Claude Managed Agents on Kubernetes. `proxyAddress` takes a free IPv4 address that you choose from the cluster's Service range, with port 3128. The hosts that the gateway may contact go under `server.config.egress.allowed_hostnames`.

```yaml
egressGateway:
  enabled: true
  proxyAddress: 34.118.224.53:3128
server:
  config:
    egress:
      allowed_hostnames:
        - api.github.com
```

Apply it with:

```bash
helm upgrade cma-server kubernetes/server/chart --namespace cma-server -f cma-server-values.yaml --wait
```